A page authored by another person can contain embedded instructions. In Claude Code 2.1.265 and its improved reading of artifacts someone else wrote, those instructions get flagged instead of passed along, because the summary regards the page as untrusted content. The improvement belongs to Claude Code's Artifact tool.